Management at a solar-installation company has signed up for Claude Platform on AWS, and a developer must connect the quote-drafting tool to it. Seeing "AWS", she reaches for one of the Amazon Bedrock clients.

Claude Platform on AWS has its own SDK client, `AnthropicAWS`, documented per language. It is separate from `AnthropicBedrockMantle` and `AnthropicBedrock`, which serve Amazon Bedrock.

Her setup has three parts. For authentication, the platform uses SigV4 and also supports short-term API keys. If several credentials are present, a documented credential precedence applies. Next comes the `workspace_id` setting. Finally, the platform has region requirements, which her chosen region must meet.

The client for her language and the details of each part are at `https://platform.claude.com/docs/en/build-with-claude/claude-platform-on-aws.md`.